The `usage` object recorded for a Claude API call, paired with a timestamp for that call, forms an application's timing log. Rolled up per task, these records give real latency numbers at the lowest possible cost, since reading logs that already exist triggers no API charge. They rank ahead of reading the code and ahead of a billed baseline run as the first place to look when finding where time goes.